**I've got the files for the Hello World Zoom App from the Zoom plugin's quick start. What order do I run things in to get it going on my machine?**

The zoom-apps-sdk quick start, part of the Zoom plugin in the anthropics/knowledge-work-plugins repository, runs its Express-backed app locally in five steps. Install the dependencies first. Then start an ngrok tunnel to port 3000, copy the https URL that ngrok gives you, and update `.env` with that URL. Start the server last.

```bash
# 1. Install dependencies
npm install

# 2. Start ngrok tunnel
ngrok http 3000

# 3. Copy the https URL (e.g., https://abc123.ngrok.io)

# 4. Update .env with ngrok URL
# ZOOM_APP_REDIRECT_URI=https://abc123.ngrok.io/auth

# 5. Start server
npm run dev
```

The address `abc123.ngrok.io` is only a placeholder for your own ngrok URL.